# Binder Gauntlet: questions and answers

**What is it?**
Binder Gauntlet is a Claude Code skill, found in Anthropic's `anthropics/life-sciences` GitHub marketplace, for designing and checking de novo miniprotein binders. Its validation and developability checks steer which designs are selected during a run. The guide leads from one target domain with a public structure to a shortlist of designs ready for design review.

**How is it installed?**
Two commands in Claude Code install it:

```
/plugin marketplace add anthropics/life-sciences
/plugin install binder-gauntlet@life-sciences
```

Running it also requires a machine with a GPU and the open-source design tools installed beforehand.

**Can it design an antibody or a peptide?**
The guide says it does not suit those, as they use different tools. It also excludes targets lacking an experimental structure of the domain of interest, targets or purposes outside the declared use case, and users who want a sequence to order without reviewing the models.

**Has a one-GPU setup been tested?**
According to the guide, Anthropic's September 2026 research post on biomolecular modeling did so. One Claude model with no sub-agents had an NVIDIA H200 for 24 hours of wall time, accelerated tool builds, a prompt of about 1,100 words and a tool reference sheet. Its in silico binding scores were reported as comparable to those of an earlier campaign able to use sub-agents and about 100 times as many GPU hours. They are predictor scores, not laboratory results.

**Does it run on a cluster?**
Route B sends each GPU step to Kubernetes or Slurm as a batch job. Claude Code runs wherever `kubectl` or `sbatch` does, submits one job per tool per batch, reads logs and result tables, and chooses the next step, with the same brief and checks. The guide says this route is documented in `cluster/README.md` but not yet run on a customer's own cluster. It should follow a single-machine run (Route A) that has proven the tool-calling file `TOOLS.md`.